A garden-planning app runs on an older Claude model through the Claude API, and its bill has grown. The developer has an eval and is about to start paying for test runs on newer models without knowing what kind of workload she has.

An eval-driven cost search lays candidates out as a grid, with model tiers as rows and effort levels as columns. Before that grid spends anything, a round-0 diagnostic characterizes the workload with three signals:

- **Output-token share:** how much of the token traffic is generated output.
- **Turns per task:** whether a task is single-shot or multi-turn.
- **Effort sensitivity:** how much results move when the effort level changes.

Together they suggest where the cheapest acceptable cell is likely to be, which tells her where to budget repeat runs. They do not change the cell where the search begins.